A session resource with `"type": "file"` appears in the example response of List Session Resources, the beta Claude API endpoint that lists a Managed Agents session's resources. The object carries a `file_id`, here `file_011CNha8iCJcU1wXNR6q4V8w`, and a `mount_path`, here `/uploads/receipt.pdf`, along with its own resource `id` and two timestamps:

```json
{
  "id": "sesrsc_011CZkZBJq5dWxk9fVLNcPht",
  "created_at": "2026-03-15T10:00:00Z",
  "file_id": "file_011CNha8iCJcU1wXNR6q4V8w",
  "mount_path": "/uploads/receipt.pdf",
  "type": "file",
  "updated_at": "2026-03-15T10:00:00Z"
}
```